With `StreamIdleTimeout`, a developer using the Anthropic C# SDK changes how long a started stream may go without data before it fails. The default limit is 5 minutes. The setting can be placed on the client or in `WithOptions`, and assigning `Timeout.InfiniteTimeSpan` means there is no limit:

```csharp
AnthropicClient client = new() { StreamIdleTimeout = Timeout.InfiniteTimeSpan };
```

The limit concerns Claude API streams that have already begun, such as one returned by `client.Messages.CreateStreaming`.